**I set `allowed_tools=["Read", "Grep", "Glob"]` in the Python Claude Agent SDK so that my skill can only use those three tools. That locks it down, correct?**

It doesn't. The `allowed_tools` list (`allowedTools` in the TypeScript SDK) is a pre-approval list. Claude can use the tools you name without stopping to ask for approval, but the list does not restrict the tools you left out.

Skills in the Claude Agent SDK run with the session's tools, so what your list achieves is uninterrupted use of `Read`, `Grep` and `Glob` while the skill runs. The wider permission flow also involves permission modes and the `canUseTool` callback. One more condition matters: Claude Code ignores this option if your organization sets `allowManagedPermissionRulesOnly` in managed settings.